**Q: Is `TraceContext` part of the main `otel` package? I tried it there while adding tracing around Anthropic SDK calls in Go, and I can't keep straight which names live where.**

It lives in a different package. The tracing code for the Anthropic Go SDK draws these names from two OpenTelemetry imports:

- `go.opentelemetry.io/otel` supplies `otel.SetTracerProvider`, `otel.SetTextMapPropagator` and `otel.Tracer`.
- `go.opentelemetry.io/otel/propagation` supplies `propagation.TraceContext` and `propagation.HeaderCarrier`.

Registering the propagator uses both imports in a single statement, with the function from the first and the argument from the second:

```go
otel.SetTextMapPropagator(propagation.TraceContext{})
```

`propagation.HeaderCarrier` comes into play when you call the Claude API without the SDK and inject trace context into `req.Header` yourself.